When the goal in Claude Code is for Claude to know things about the project it is working in, an output style is the wrong place for that information. Output styles govern how Claude responds during a session, meaning its role, tone, and format. The feature meant for knowledge about your project is CLAUDE.md, so that material belongs there.